After an interruption, some emails may already have been moved or flagged, and the restored chat may lack its final part. Review what was actually done first, and only then resend the request. Resending is necessary because Claude for Outlook never picks up a stopped task on its own. Reopening the Claude pane usually brings back your latest chat, but the work does not continue from there.